**Interesting one: we received an `anthropic_access` event for a message sent a week before Access Transparency was enabled. So coverage is retroactive after all?**

Don't count on it. Content that was already in your retention window at enablement might generate events when Anthropic personnel access it, which would explain what you saw. Anthropic makes no coverage guarantee for content written before enablement, though, so other older messages could be viewed without an event. Access Transparency applies from the time it is enabled for your organization or workspace, and that enablement date is the start of reliable coverage. Allow for a short ramp-up as well: up to 2 hours can pass between enabling Access Transparency and your content being covered.